A researcher has cloned anthropic-sdk-python to try a small patch. He knows the project uses `uv` and is about to run the formatter and the tests through it himself.

The repository has four entry points for building, testing and linting, written together as `./scripts/{bootstrap,format,lint,test}`. Its CLAUDE.md says always to use them to format, lint and run the tests, and to pass pytest arguments through `./scripts/test`:

```sh
./scripts/format
./scripts/lint
./scripts/test
```

The scripts already run through `uv`. CLAUDE.md allows a contributor to call `uv` directly for only two purposes, adding a dependency and running an ad hoc script, and never to format, lint or test. The researcher uses the scripts for his patch.